**Who can add to your Vercel bill**

A Vercel Sandbox billed to your Vercel account goes to anyone able to create a session in your workspace using the self-hosted `environment_id`. That is the warning attached to the Vercel self-hosted sandbox quickstart in anthropics/claude-quickstarts, where a webhook function launches sandboxes for queued managed-agent sessions. The quickstart names the boundary that governs this access in one sentence: "The environment is the unit of trust."